**Checking for complete work at the Stop event**

Were tests run after code changes, did the build succeed, were all user questions answered, and is any work unfinished? A Claude Code hook of type `prompt` on the `Stop` event, with matcher `"*"`, can put these four checks to an LLM by pointing it at the transcript file:

```json
"prompt": "Review the full transcript at $TRANSCRIPT_PATH. Check: 1) Were tests run after code changes? 2) Did the build succeed? 3) Were all user questions answered? 4) Is there any unfinished work? Return 'approve' only if everything is complete."
```

The plugin-dev toolkit's "Advanced Hook Use Cases" reference, which states that the LLM can read that file, files the example under context-aware prompt hooks.